A support team manager has collected sample customer questions, each matched with a reply she considers good. She would like a cheaper model to learn from them and wonders where the rest of the training material would come from. Amazon Bedrock Model Distillation, available in preview for Claude 3 Haiku as of Anthropic's December 3, 2024 announcement, produces that material itself.

Her samples are what the service calls example prompt-response pairs. Anthropic said the service automatically applies different data synthesis methods, ranging from generating similar prompts to creating new high-quality responses based on those example pairs. The synthetic training data is generated from Claude 3.5 Sonnet, the teacher model, and is followed by training and evaluation of Claude 3 Haiku, the student. The methods are applied automatically, which spares her the manual crafting of examples that traditional fine-tuning requires.